**Q: Help! My project on claude.ai/design suddenly won't let me change anything. What happened?**

It has most likely moved to Claude, which makes the standalone Claude Design copy read-only for everyone. If so, a banner at the top says it moved. Click "Open in Claude" there to keep working. If Claude says "This artifact is private," click "Request access," or ask an admin in your organization if that button is missing. If the banner names someone to ask, ask that person to share the artifact with you.

No banner points to a different cause: you may have only view access, or your individual plan may have ended. With an ended plan, you can still move your own projects to Claude, download them, or delete them.